**I'm writing one wrapper for the Claude organization analytics endpoints. Can I use the same `product` list and always group by product?**

Not everywhere. The canonical Cost & Usage product names in the Claude API's organization analytics are `chat`, `claude_code`, `cowork`, `office_agent` and `chat_cowork_unified` (Chat and Cowork unified), but endpoints differ in which ones occur:

- On `/plugins`, only `cowork`, `claude_code` and `chat_cowork_unified` occur, because they are the only surfaces with plugin attribution.
- On `/artifacts`, only `chat`, `claude_code`, `cowork` and `chat_cowork_unified` occur.
- `/apps/chat/projects` doesn't support the product dimension, and it rejects a `product` entry in `group_by[]` or `filter[]`.

Have your wrapper leave `product` out for the projects endpoint.